A school district's planning officer asks Claude for enrollment trends from data kept in Databricks. He would like to watch the analysis as it advances and see any charts right where he is working. A coworker mentions seeing exactly that, and he wants to know what it depends on.

It depends on the client, the application he uses to talk to Claude. With the Databricks Genie connector, clients that support MCP Apps render an interactive View. That View appears inline and shows three things: Genie's progress, its visualizations and its results. The condition matters, because the inline View is described for clients with MCP Apps support. To get the experience his coworker described, the planning officer should use the Databricks Genie connector from a client that supports MCP Apps.